**Why uploads stopped reaching members after one rollback**

A pipeline used to upload a plugin version and see members get it straight away. After a single rollback through the Claude Enterprise Plugins API, new uploads are stored but stay unserved. The cause is the pin, which holds a plugin on one version. Any served-version change that succeeds sets it, including a request that repeats the version already served. There is no reversing it, in claude.ai or through the API. To serve a later upload through the API, choose it with `POST /v1/organizations/plugins/{plugin_id}`.